# Decision guide: how `trade-study-report` scores a variant manifest

In Anthropic's claude-for-manufacturing plugin (repository anthropics/claude-plugins-official), the `trade-study-report` skill reads a variant manifest, a table of design variants that the `design-space-explore` skill emits under version 4 of a handoff contract. The contract is not part of any chain, but the pairing mirrors how `daily-production-report` consumes what `breakdown-diagnosis` emits in Chain 4.

**Where do analysis results come from?** They do not come from `design-space-explore`, which runs no simulation. It creates the variants and the manifest, and an analysis tool or a person then evaluates each variant and returns results. For this reason `analysis_results` is optional and sits on the variant row instead of in a separate payload.

**Which rows carry `analysis_results`?**

| Rows with results | Meaning | Required behavior |
|---|---|---|
| None | No analysis has been run | Produce the scored comparison, clearly marked judgment-based, not analysis-based |
| Some | Partial analysis | Score the analyzed variants, report the gap, never impute a score |
| All | Complete | Score normally and cite each result to its source |

**What if a property is missing?** Apart from analysis, each row has a `properties` object of model-computed values, each with its unit:

```yaml
properties:
  mass: { value: 0.412, uom: kg }
  volume: { value: 152.6, uom: cm3 }
  bounding_box: { x: 180, y: 96, z: 42, uom: mm }
```

A value that the CAD model could not compute is left absent and is not written as zero. The contract gives the reason: `mass: 0` describes a massless part instead of an unmeasured one, and that variant would win a lower-is-better weight criterion outright.